The platform team at a ferry operator gives Ingrid temporary AWS credentials that come in three parts: a key ID, a secret and a token. Her JavaScript code calls Claude through AWS Bedrock from Vercel Edge Runtime, where the default AWS credential provider chain isn't available, so she has to supply all three herself and needs the exact field names.

A custom credential provider for the `AnthropicBedrock` client in `@anthropic-ai/bedrock-sdk` follows the `AwsCredentialIdentityProvider` interface. It is an async function that returns an object with `accessKeyId`, `secretAccessKey` and `sessionToken`:

```js
const customCredentialProvider = async () => {
  return {
    accessKeyId: 'your-aws-access-key-id',
    secretAccessKey: 'your-aws-secret-access-key',
    sessionToken: 'your-aws-session-token',
  };
};
```

The `sessionToken` field is optional and is used with temporary credentials, so Ingrid includes it, while a colleague whose credentials are not temporary can leave it out. She connects the provider by returning it from the async function she passes as the client's `providerChainResolver` option.